A horoscope-style daily message feature on a PHP astronomy club site builds each chat turn by passing the text first and the speaker second. Before upgrading, the volunteer maintainer wants to know whether a clean static-analysis run will prove those calls safe.

It will not. In Claude's PHP SDK for API version `2026-10-21`, `MessageParam::with()` and `BetaMessageParam::with()` return the class that matches `role`, and `role` is now their first parameter. A positional call in the old order throws `UnhandledMatchError`, which the PHPStan analyzer does not warn about. The error is a `TypeError` if `content` is a list or `role` is an enum case.

```php
// Old order, now throws
MessageParam::with('Hello, Claude', 'user');

// New order
MessageParam::with('user', 'Hello, Claude');
```

Calls with named arguments need no edit. `UserMessageParam::with('Hello, Claude')` avoids the ordering question, because it takes no `role`.